Why might a research assistant built on Claude Sonnet 5 skip its search tool more often than its developer wants? One thing to check is whether the Claude API request passes `thinking: {type: "disabled"}`. Without thinking, Claude Sonnet 5 reaches for tools less and is less likely to weigh searching at all. When the product needs both thinking off and dependable tool calls, the remedy is a direct system-prompt nudge that pushes the model to use its tools.